**`/passes` in Claude Code**

`/passes` is the Claude Code command for sharing a free week of Claude Code with friends. It is typed inside a session, at the start of a message, like other slash commands. Not every user sees it: the command is visible only when your account is eligible, so an account that isn't eligible won't find `/passes` among its commands.